**Q: On our self-hosted runner for Claude Code, the first push of a new branch uploads the whole tree when the clone is out of date. Any fix?**

There is one, in Claude Code 2.1.257 (September 1, 2026). That release improved this command:

```
claude self-hosted-runner --configure-git
```

In addition to what it already configured, the `--configure-git` option began enabling git push negotiation. With negotiation on, the first push of a new branch from a stale clone sends only the new commits, where previously the whole tree was uploaded. That is the exact situation you describe, so use `--configure-git` on version 2.1.257 or later.